# How Claude Code limits subagents

A subagent is an agent that Claude starts with the Agent tool during a Claude Code session. Two environment variables bound subagents today, one for breadth and one for depth, and a third that once bounded the total no longer works.

Breadth is governed by `CLAUDE_CODE_MAX_CONCURRENT_SUBAGENTS`, available in Claude Code v2.1.217 or later. It is the number of subagents that can be running in one session before the Agent tool refuses to spawn another. On your machine the default is 64, or 32 when the machine has 4 GB of memory or less. Before v2.1.349 the default could be as low as 20. The variable takes a positive whole number in plain digits and ignores any other value.

Depth is governed by `CLAUDE_CODE_MAX_SUBAGENT_SPAWN_DEPTH`, also introduced with v2.1.217. It counts the subagent layers allowed below the main conversation. At the default of 3, subagents can spawn subagents of their own, but one at the third layer can't spawn further. A value of `1` turns nesting off. Because anything other than a positive whole number in plain digits is ignored, the depth limit can be moved but never removed. The default has changed once: v2.1.217 through v2.1.218 used 1, which kept a subagent from spawning its own unless you raised the limit, and v2.1.219 raised it to 3.

The retired variable is `CLAUDE_CODE_MAX_SUBAGENTS_PER_SESSION`. It used to cap the total number of subagents spawned with the Agent tool over one session, 200 by default, and a spawn past the cap failed with `Subagent spawn limit reached`. Claude Code v2.1.224 removed it, so setting it is now a no-op, while the concurrent and depth limits remain in force.